**Q: My Claude Code mod should add something I can type myself, plus something Claude can use on its own. Where do I set those up, and will they be ready for my very first message?**

The first is a command, which the user runs, and the second is a tool, which Claude calls. A mod can add both, and both get registered in a `session.start` hook. Claude Code waits for that hook to finish before the first prompt, so anything you register there is available from the first turn.

```javascript
on('session.start', async ($, e, next) => {
  await $.tool.register({
    name: 'ticket',
    description: 'Look up a ticket by its id and return its title and status',
    inputSchema: { type: 'object', properties: { id: { type: 'string' } }, required: ['id'] },
  })
  await $.command.register({ name: 'standup', description: 'Summarize what changed today' })
  return next(e)
})
```

You then handle the command in a `command.run` hook and the tool in a `tool.call` hook.